`tool_choice` is the optional Claude Messages API parameter that says how the model should use the tools provided in `tools`. Its `type` takes four values. `"auto"` lets the model decide whether to use tools. `"any"` makes it use any available tool. `"tool"` makes it use the tool named in `tool_choice.name`. `"none"` means the model is not allowed to use tools.

```json
{"tool_choice": {"type": "auto"}}
```